A plugin's files get checked twice on the way to a listing in the Claude plugin directory: once before submission and again after it. You start the earlier check yourself by opening the plugin submission form at claude.ai/directory/manage and selecting **Validate**, and that check is called validation. The later check, which waits until the plugin has been submitted, is called the scan. Both belong to the directory's developer portal.